The REVIEW.md file in Anthropic's anthropic-sdk-rust repository marks as "Important" a hand-written list of fields, variants or names that generated code also carries, where a missed member would cause a bug and no tripwire test exists. It treats two kinds of comment the same way: a comment that restates the code, and a comment that runs past three lines on a symbol that is not public.